**Two of our services call Claude Opus 5.6. One sends `thinking={"type": "adaptive"}` and the other sends no thinking setting at all. Which one is wrong?**

Neither is wrong. Those are the two valid thinking configurations for Claude Opus 5.6 on the Messages API, and adaptive thinking is on in both. Leaving out `thinking` (`Thinking` in C# and Go) doesn't switch it off.

When one service should think less, lower its effort level, the setting that controls how much the model thinks. In Python:

```python
client.messages.create(
    model="claude-opus-5-6",
    max_tokens=16000,
    thinking={"type": "adaptive"},
    output_config={"effort": "low"},
    messages=[{"role": "user", "content": "..."}],
)
```

Deleting the `thinking` line from this call leaves it valid, with adaptive thinking still on.